**Q: A subsidiary's workspace sits inside our Slack Enterprise Grid, and nobody connected it individually. Is it ours in Claude Tag? Every lookup 404s.**

It's yours as long as your organization's Grid connection is active and no other organization has connected that workspace. Ownership and setup are separate in the Claude Tag API (beta, Claude Enterprise only): a workspace is set up once Claude Tag holds a settings record for it. Until then, a workspace owned only through the Grid returns `404` in three situations: filtering List Slack Workspaces by its Slack ID, listing its channels, and looking up one of its channels that isn't set up. After setup, the API handles it like any other workspace.